Downstream Tapioca users of the Anthropic Ruby SDK have seen `.rbi` output that used to be valid become errors after a Sorbet upgrade. To keep that from reaching them again, the repository's CLAUDE.md attaches a condition to any change of the lockfile's `sorbet` entry: the same PR must include whatever fixes the Sorbet signatures in `rbi/` need, and the contributor runs the full type check, `rake typecheck`.